# Field briefing: frontmatter for Claude Code plugin slash commands

A slash command in a Claude Code plugin begins with frontmatter, a block of settings enclosed by `---` lines. The file `plugins/example-plugin/commands/example-command.md` in the anthropics/claude-plugins-official repository includes a reference list of what that block can hold. It names four supported fields: `description`, `argument-hint`, `allowed-tools` and `model`.

**`description`** holds a short description of the command. This is the text shown in /help.

**`argument-hint`** gives the user hints about the arguments that the command takes. The example command sets it this way, with angle brackets around a required argument and square brackets around an optional one:

```yaml
argument-hint: <required-arg> [optional-arg]
```

**`allowed-tools`** lists the tools that are pre-approved for the command, which reduces permission prompts. Four tools are pre-approved in the example command:

```yaml
allowed-tools: [Read, Glob, Grep, Bash]
```

**`model`** overrides the model used for the command. The reference list offers "haiku", "sonnet" and "opus" as example values. The example command's own frontmatter does not include this field.

The four fields fall into two groups. Both `description` and `argument-hint` supply text that the user sees, one in /help and the other as a hint about arguments. The remaining pair, `allowed-tools` and `model`, affects how the command runs: which tools are approved in advance, and which model is used.